**Fields on a `user.define_outcome` event in Claude Managed Agents?**

Besides `type`, there are three. `description` says what the deliverable is. `rubric` is an object of the form `{ type: "text", content: "<rubric string>" }` holding the criteria that each iteration is graded against. `max_iterations` is optional, with a default of 3 and a maximum of 20. With the TypeScript SDK and an existing `session`:

```typescript
const STARTER_RUBRIC = `# Report rubric
- Every claim cites a source URL
`;

await client.beta.sessions.events.send(session.id, {
  events: [
    {
      type: "user.define_outcome",
      description: "Write a competitor-pricing report as report.md",
      rubric: { type: "text", content: STARTER_RUBRIC },
      max_iterations: 5,
    },
  ],
});
```

The rubric string sits inside `content`, wrapped in that object. This event replaces `user.message` as the kickoff, so send only one of them.